**Q: Our trust and safety team lives in a ticketing system. Is there a programmatic way to get Anthropic's Safety Cases into it and send our answers back?**

Yes, use the Safety Cases API, a beta part of the Compliance API. It lets your own tools list, read, and respond to Safety Cases over HTTP. A Safety Case is a case that Anthropic sends your organization, with flagged messages for your team to review. Your integration can find each new case, read its flagged messages, and send your team's response.

The deadline is the reason to automate. Your team has 7 calendar days for the whole job: noticing the Safety Case, investigating it, and responding. Those are calendar days, so weekends count against you.